About 750k words fit in 1M tokens on Claude models that came before Claude Opus 4.7, but that estimate overstates the capacity of newer tokenization. A better figure there is roughly 555k words per 1M tokens, or around 2.5M Unicode characters. The smaller estimate applies to the current Claude tokenizer, which arrived with Claude Opus 4.7.